**Route format in a Claude Enterprise MCP tunnel**

A route maps a name to the internal URL of a server, and the tunnel stack of a Claude Enterprise MCP tunnel needs at least one. The name may use lowercase letters, digits, and hyphens. The internal URL follows the form `scheme://host:port` and carries no path. The whole route fits on one line:

```yaml
docs: http://docs-mcp.example.corp:8080
```

Here `docs` is the route name and the rest is the internal URL.